**A finance team's questions about spend on Claude Platform on AWS**

**When do we pay?** After the fact. Claude Platform on AWS bills through AWS Marketplace in Claude Consumption Units (CCUs). Metering is hourly, and the charge arrives monthly in arrears on your AWS bill. There is nothing to prepay, no CCU balance, and no commitment.

**Can we set a budget ceiling?** Yes. Someone holding the Admin role in the Claude Console can set a monthly limit beneath the usage tier's spend cap at `platform.claude.com/spending/spend-limits`, for the whole organization or for individual workspaces. Amounts are US dollars at list prices, and each limit needs at least one email recipient.

**Is the ceiling exact?** No. Spend figures can trail real usage by roughly 2 hours, so consumption may pass a limit or the tier cap before requests are refused. You pay for the overshoot.

**What do engineers see at the limit?** Requests return HTTP 400 until the limit is raised or removed, or until 00:00 UTC on the first day of the next month.

**Who is told?** That depends on what stopped the requests:

- *Organization spend limit:* only the organization's **Email recipients**.
- *Workspace spend limit:* that workspace's **Email recipients** (the organization's, if it has none) and the AWS Marketplace sign-up address.
- *Tier cap:* the organization's **Email recipients** and the AWS Marketplace sign-up address.

**Can we just notify all admins?** Role-based recipients aren't offered on Claude Platform on AWS, so list each address.